**Q: I've uploaded a few files through the beta Files API of the Claude API and want to see them listed. My guess is that I use the same path as the upload but switch to GET. Is that right?**

Yes, that is right. In the beta Files API, the List Files operation is a `GET` request to `/v1/files`, the same path that accepts a `POST` for Upload File:

```
GET /v1/files
```

Leave the path without a file ID when listing. Adding one, as in `GET /v1/files/{file_id}`, calls a different operation, Get File Metadata, which concerns the single file whose ID replaces `{file_id}`.